# How to set up your organization's connectors in Claude Enterprise

Connectors let Claude reach other applications so that members can work with live context. These steps take an Owner or Primary Owner from plan to configuration.

**1. Write down the plan.** List each connector, the groups that get it, and its depth, either read-only or read-write.

**2. Take the write rows to your risk owner.** This is the person who owns data risk. For each entry with write access, present the workflow that requires it, the group that will carry it, and how the risk of writing differs from the risk of reading.

**3. Learn how any custom connector works before approving it.** Custom connectors are built and added using remote MCP. MCP is the open standard that connectors are built on. Understanding how such a connector is built and added tells you what you are approving.

**4. Raise Claude Code's network reach in the same conversation.** It is the same question applied to the network. Claude Code's sandboxed Bash tool runs in a sandbox with allowed domains, and those domains are set in Claude Code's managed settings. Your platform lead owns them.

**5. Configure access in Organization settings.** The connectors you add and the per-group scoping sit there alongside your groups and their role assignments.

**6. Decide who opens the member gate.** The member gate is the step that authorizes Claude to act as a given member. By default, each member connects their own account and you cannot do it for them. Where you use enterprise-managed authorization (EMA), you stand that gate up centrally in Organization settings, and everyone in scope gets the connector on first login. Connectors whose provider has not built EMA support still require members to connect themselves.